**Specifying a brand with numbers**

Positive metrics get #28A745, cautions get #FFC107, and an H1 is 32pt, bold, in Acme Blue. The logo sits top-left on the first page or slide, 120px wide, with at least 20px of padding on all sides. Captions are 9pt regular in Neutral Gray, and the Segoe UI font has listed fallbacks. Most hex colors also carry RGB values, and each one has an assigned use. These concrete specifications for the fictional Acme Corporation come from the `applying-brand-guidelines` example skill in Anthropic's claude-cookbooks repository.